An ed-tech team drafts two network rules for Claude in Slack: one to permit cloning its course-content repository from GitHub, and another to switch off searching the web. Neither rule changes anything.

Claude Tag domain entries (API in beta, Claude Enterprise organizations only) are allow and block rules in a Bundle, and they apply only to requests going through Agent Proxy. In an Anthropic-hosted environment, API requests and Git operations on GitHub fall outside them. Those are controlled by the set of repositories that Claude can use, so the course repository has to be part of that set.

Web search is outside domain entries as well. It runs on Anthropic's servers, and no network setting controls it, so neither a block entry nor the environment's network access setting turns it off.